**Is it true that Claude can leave a comment for my teammates on a shared email thread through the Spark plugin?**

That's true. The Spark plugin lets Claude post team chat comments on shared email threads, which its listing describes as collaborating in context. You could ask Claude to read a shared thread and then post a comment there summarizing the open question for the team. The plugin's tool list includes a `comment` tool. Related team features in the plugin include sharing messages with the team and sharing drafts with teammates for review.